Anthropic's article "How to scale agentic coding across your engineering organization" warns that vague descriptions like "this isn't working" don't give an AI enough information to help effectively. It recommends sharing full error messages, stack traces and the specific action that triggered the issue, copying terminal output or browser console errors directly into the session. Developers should also describe the environment (operating system, language versions, framework details and relevant dependencies) and include the related code, configuration or data.